**When `notifications/claude/channel` events are dropped**

`notifications/claude/channel` events, which an MCP server emits to push messages into a Claude Code session, are discarded silently in two situations. One is that the session hasn't loaded the server as a channel. The other is that the organization policy blocks it. In both, Claude Code returns no error to the server. Channels are in research preview, and Team and Enterprise organizations must explicitly enable them, so the policy case is worth checking on those plans.